**Q: Which C# patterns look suspicious but shouldn't be reported when reviewing anthropic-sdk-csharp?**

The repository's own don't-report list in REVIEW.md of anthropics/anthropic-sdk-csharp includes three compiler-level patterns, each with a condition. A null-forgiving `!` is fine in `src/Anthropic.Tests`. The directive `#pragma warning disable CS0809` is left alone when it surrounds an `[Obsolete(..., true)]` override on a platform client, meaning a class deriving from `AnthropicClient`. A target-framework `#if` with no `#else` also goes unreported when it only adds an overload, or passes an argument that `netstandard2.0` lacks.